**Our sync job pushes the desired state to every Claude Tag Bundle each night. Most pushes change nothing, so none of those should fail, right?**

Some can. Two Bundle errors in the Claude Tag API (beta, Claude Enterprise organizations only) come back with status `400` even for a request that would change nothing:

- `bundle_on_call`: the Bundle belongs to your organization's on-call setup.
- `bundle_attachment_not_supported`: the Bundle has an attachment that the API doesn't support editing.

For both, the change is made in claude.ai instead. There's one exception: a Bundle with an unsupported attachment can still have its credentials deleted with the API. Have the job read `error.details.error_code`, skip Bundles that return either code, and flag them for someone to edit in claude.ai.